A finance director at a mid-sized distributor has a question from her controller: now that both staff and AI tools work in the company's budget files, is there anything in the Claude marketplace meant to keep a record of what happens to those files? She finds a listing for Rockhopper in the Claude marketplace on claude.com. Rockhopper describes itself there as "the audit trail and governance layer for every file your team and your AI touch." The description covers both sources of edits the controller asked about, people and AI. The listing has an "Add to Claude" link and describes Rockhopper MCP, which connects governed spreadsheets, presentations and documents to an AI assistant.